**`bash` in a cloud environment with Managed Agents async tools**

The `bash` tool in a cloud environment uses one shell per thread when a Claude Managed Agents session has async tools. Every script that the agent runs on a thread shares that shell, so a call may have to wait until the running call ends. The working directory and environment variables can persist between calls, even across scripts, yet a shell restart can come at any time, which makes them unreliable. A process left in the background doesn't keep the session `running`. It can survive an interrupt, and it can stop once the sandbox has received no calls for a few minutes.